**Q: Must I pass a flag to turn thinking on, or is it automatic? We call several Claude models through the Messages API.**

A: The default varies by model. `claude-opus-5-6` has thinking on by default, so a plain request needs no extra field. For a Claude 4.6 or later model that has thinking off by default, send `thinking: {"type": "adaptive"}` in the request. In Python, with `model_name` holding the ID of such a model:

```python
message = anthropic.Anthropic().messages.create(
    model=model_name,
    max_tokens=1024,
    thinking={"type": "adaptive"},
    messages=[{"role": "user", "content": "Which is larger, 3/7 or 4/9?"}],
)
```

Thinking tokens count toward `max_tokens` and are billed as output, so leave room in the limit for them as well as for the answer.